A `tool_use` block from Claude's computer use toolset (`computer_toolset_20260801`) has an `id`, the member tool in `name`, `"toolset_name": "computer"` and an `input` containing that member's parameters. This one presses Tab four times:

```json
{
  "type": "tool_use",
  "id": "toolu_01Sb4g7TkY9wLu3pX6zM8eQc",
  "name": "key",
  "toolset_name": "computer",
  "input": { "text": "Tab", "repeat": 4 }
}
```

Other members keep the same outer shape. A `scroll` call might have the input `{"coordinate": [500, 400], "scroll_direction": "down", "scroll_amount": 3}`, and a `zoom` call `{"region": [100, 200, 400, 350]}`.